Anika maintains the client side of a desktop assistant. When a server asks for more input, her code resends the call with the same id and only the new answers, dropping the original arguments. A colleague's review flags the retry logic.

The Multi Round-Trip Requests pattern in the Model Context Protocol (MCP) specification, revision 2026-07-28, lets a server obtain client input before completing a request. Its sequence runs as follows:

1. The client sends a request (id: 1).
2. The server returns an `InputRequiredResult` containing `inputRequests`.
3. The client sends the request again (id: 2) with the original params plus `inputResponses`.
4. The server returns the response.

Anika's retry differs from step 3 in two ways. She changes it to use a different id, and she keeps the original params so that they travel alongside the matching `inputResponses`.